# Terminal walkthrough: `gcloud` first, Terraform second

The file `customer-bucket-setup-gcs.tf`, downloaded from the Claude Console, builds the Google Cloud Storage bucket for customer-owned storage in Enterprise Frontier Safeguards (beta). Run everything below from the folder where you saved it.

**Sign in twice.** Both logins come before Terraform:

```bash
gcloud auth login
gcloud auth application-default login
```

**Turn on three services.** The `--project` flag takes the project ID:

```bash
gcloud services enable storage.googleapis.com --project acme-claude-storage
gcloud services enable cloudkms.googleapis.com --project acme-claude-storage
gcloud services enable iam.googleapis.com --project acme-claude-storage
```

**Initialize and apply.** The Console dialog prints these two commands with your own values in place of the sample ones:

```bash
terraform init
terraform apply \
  -var "project_id=acme-claude-storage" \
  -var "project_number=123456789012" \
  -var "organization_id=8a3f2c1e-5b7d-4e9a-a1c6-2f4e8d0b7c35" \
  -var "bucket_name=acme-claude-retention" \
  -var "region=us-east5"
```

Notice that the project is identified in two ways. Terraform wants the ID and the number together. Registration through the Admin API wants only the number, as a string in `provider_config.project_number`, and Anthropic refuses an ID there. The download dialog asks for the ID.

**Read before you type.** On the first apply, Terraform stops at `Enter a value:`. The line to look for is:

```text
Plan: 42 to add, 0 to change, 0 to destroy.
```

An exact match earns a `yes`. Any other plan gets a `no`, followed by a new download saved over the old file and a rerun of both `terraform` commands. A plan that is still different after that goes to your Anthropic account team.

**Save your work.** Keep the full folder and a copy of the apply command. The Console hides the command after **Test setup** passes or the bucket is activated through the Admin API.